An organization running Claude Desktop on 3P (third-party) may want saved "Always allow" approvals for write tools, meaning MCP tools that are not marked read-only, to lose their effect, while scheduled tasks hold on to their approvals and people remain able to allow a tool for a single task. Switching off the managed-configuration key `mcpWriteToolsAlwaysAllowEnabled` produces that result, provided that `mcpPersistentAlwaysAllowEnabled` is not also off, because in that case the write-tool key has no effect.